**Coding with Claude in the terminal using assistive technology**

Developers who rely on a screen reader, the assistive tool that conveys on-screen text through speech or braille, can work with Claude on code in the terminal. The interface that supports this is the command-line interface of Claude Code, known as the Claude Code CLI. If someone asks whether Anthropic's terminal coding product is usable with a screen reader, the answer for the CLI is yes.